**Three misconceptions about combining Claude models**

*"Executor-advisor and orchestrator-worker are two names for one design."*
They are separate patterns on Claude Platform, and the handoff is what separates them. An executor, the model carrying out a task, sends its hard decisions to an advisor. An orchestrator, the model directing a job, sends bulk work to workers that cost less. In a deep research application, escalating "which of these conflicting findings should we trust?" is the first pattern, and farming out the reading of many documents is the second.

*"Because the patterns differ, they must serve different goals."*
Both are multimodel strategies with one shared purpose. Each matches a lower-cost model with a frontier model so that the bill for most tokens is calculated at the lower rate.

*"Any Claude model can be dropped into such a design with no preparation."*
Take Claude Fable 5.2 (`claude-fable-5-2`), the latest Fable model and Anthropic's most capable model open to all customers. It is built for demanding reasoning and long-horizon agentic work, which makes it worth testing as the frontier half of a pair. Its release has documented breaking changes, feature support and pricing. Check the breaking changes before moving existing code to it, confirm that it supports the features that the design relies on, and use its pricing when estimating cost. An organization with a zero data retention (ZDR) arrangement should also check the data retention requirements of Claude Fable 5.2 before using it.